Three model names are on the whiteboard at a property-management company, and the team cannot agree which should power its agent for triaging repair requests. One engineer argues for whichever has the lowest token price.

For most agent workloads on Claude Platform, the recommended starting point is Claude Opus 5.6. Once the agent works on it, there are two ways to look for savings: lower the effort level, or switch to a lower-cost model, Claude Sonnet 5.6 or Claude Haiku 5.5.

The measure for comparing these options is cost per completed task. The team can run one set of sample repair requests through Claude Opus 5.6, then again at lower effort, then on each cheaper model. For every run, they divide total spend by the number of requests that were triaged correctly and compare those figures.